Nadia runs a small pottery studio and writes its monthly email herself. She already uses ActiveCampaign, and she wonders whether she can handle her email work from inside Claude.

The Claude marketplace lists a connector named ActiveCampaign, at claude.com/marketplace/plugins/activecampaign-connector. A connector is something a person adds to Claude so it can work with another service, and this listing carries an "Add to Claude" link for doing that. Its one-line summary names four jobs: create and send campaigns, build automations, automate reporting, and analyze performance. For Nadia, that covers writing and sending the monthly email and looking at how it did afterwards. She opens the listing page and follows the "Add to Claude" link, which opens in a new tab.